To trace where each credential accepted by a self-hosted Claude Managed Agents server comes from, you need to look in only three places: yourself, your identity provider and the server. You may have set or created the credential, the identity provider may have issued it, or the server may have produced it, as with the token that accompanies each piece of work given to a worker. No accepted credential is issued or held by Anthropic.